`aws-external-anthropic:ListWorkspaces` is an account-scoped IAM action on Claude Platform on AWS. It belongs in a policy statement whose resource is `"*"`, apart from statements that target a workspace ARN. Naming a workspace ARN for an account-scoped action has no effect. A statement that grants it looks like this:

```json
{
  "Effect": "Allow",
  "Action": ["aws-external-anthropic:ListWorkspaces"],
  "Resource": "*"
}
```